**Thinking modes and effort defaults: Claude Mythos 5 among its neighbors**

Claude models have handled reasoning in two ways. Earlier models offered extended thinking, a manual mode governed by `budget_tokens`. Adaptive thinking moves the decision to the model, which chooses how much to think, and the developer influences that choice through the effort parameter.

Claude Mythos 5 uses adaptive thinking, and the mode is always on. When a Claude API request leaves effort unspecified, the model runs at `high`. Three lower-priced models start one setting apart, at `medium`:

| Model | Thinking | Default effort | Input / output per million tokens | Knowledge cutoff |
| :-- | :-- | :-- | :-- | :-- |
| Claude Mythos 5 | Adaptive (always on) | `high` | $10 / $50 | Jan 2026 |
| Claude Opus 5.6 | Adaptive (always on) | `medium` | $4 / $20 | Oct 2026 |
| Claude Sonnet 5.6 | Adaptive (always on) | `medium` | $2 / $10 | Oct 2026 |
| Claude Haiku 5.5 | Adaptive | `medium` | From $0.10 / $0.50 | Jun 2026 |

Claude Haiku 5.5 is the one row whose thinking is adaptive without the "always on" qualifier, and its prices are starting figures. All four models share a 1M-token context window and a 128K-token maximum output.

The differing defaults matter in evaluations. If a verified organization sends the same prompt to Claude Mythos 5 and Claude Sonnet 5.6 on the Claude API with no effort value, it is comparing `high` with `medium`. Setting the effort parameter explicitly on both requests removes that difference.